Thinking summaries can be streamed to a user interface built on the Claude API. Thinking is Claude's reasoning before an answer, and in this pattern the application displays a summary of that reasoning while it arrives and then displays the answer. What the user sees first is a summary of the thinking. The developer chooses how much of Claude's reasoning is visible.